The MCP Apps Working Group's success criteria address both stability and upkeep of MCP Apps, the official extension for interactive user interfaces over the Model Context Protocol (MCP). Breaking changes are to be rare, documented, and preceded by an appropriate deprecation and migration path. The extension specification, SDK, reference host, and examples are to be actively maintained, with responsive triage of specification and SDK issues.